While filling in a setup checklist for a sheet-music annotation service, Ingrid reached a line asking how each music school's record should be classified. Her service runs Claude on Amazon Bedrock today, with a move to Google Cloud under discussion, and she worried that one of the two options would be refused on a cloud provider.

The records are Claude Platform user profiles, which attribute requests to end customers, and the classification is the profile's access type. It takes the value `application` or `passthrough`. Amazon Bedrock works with either one, and so does Claude Models on Google Cloud (Google managed).

Neither of these two platforms forces her choice, so Ingrid can select the access type on other grounds. This statement covers those two platforms specifically, and she should check separately before assuming the same of any other cloud offering.